**The second subject of the Claude Opus 5.5 system card**

Two subjects make up the Claude Opus 5.5 system card. Safety evaluations are one of them, and the deployment decisions for the model are the other. The card therefore serves as a record of what was decided about deploying Claude Opus 5.5, in addition to how the model was evaluated. Both parts belong to a single document, published at https://www.anthropic.com/claude-opus-5-5-system-card.